At a logistics company, a backend developer named Temi has an older REST service for shipments that the mobile team wants to reach through GraphQL. She plans to build the bridge with an AI coding agent and wants it to follow Apollo's official rules rather than guess.

Connectors Spec, identified as `ApolloConnectorsSpec`, fits her case. It is one of the three tools in Apollo GraphOS Tools, a hosted MCP server listed in the Claude marketplace as "GraphOS MCP Tools." The tool gives agents access to the official Apollo Connectors specification, which is used for REST-to-GraphQL integrations. That access serves both creating an integration and modifying one, so Temi's agent can consult the same specification when she first connects the shipment service and again when the integration needs changes.